A project manager at a small game studio read that capacity for the Claude integration behind their character dialogue tool had gone up, and she began drafting a ticket asking someone to apply for the increase. No ticket was needed. The change to Claude API rate limits and usage tiers that Anthropic announced on June 26, 2026 required no action from organizations; the announcement says, "You don't need to do anything." Rate limits, the caps on API use, went up, and the usage tiers, the levels an organization can be on, became Start, Build, and Scale. If she wants to know the outcome for the studio, the place to look is the Claude Console, where an organization can check both its tier and its current limits.